A product designer, Mei, cares about one moment: when a person staring at a chat window first sees something to read. She finds first-token times in the Claude Cookbooks latency optimization results and is about to use them as that moment.

They are not always the same thing. The field `call_first_token_secs` in `sweep.jsonl` and `baseline.jsonl` counts to the first generated token, thinking included. When a model call thinks before it writes, that first token is a thinking token, and nothing readable reaches the client yet.

The latency optimization notebook deals with this by estimating a task's first visible token: it adds the first call's thinking, at that call's own rate of output. The amount of thinking per call is recorded in `call_thinking_tokens`. For these two files Mei should label the visible figure as an estimate; `race.jsonl` measures it directly in `call_first_visible_secs`.